Wen is building an internal agent that triages bug reports, and she has spent a while searching the library's options for a proxy setting so that its requests go through the company's LLM gateway, the proxy between Claude Code and the model provider.

She won't find one, because the Agent SDK has no gateway-specific options. It spawns a Claude Code process and passes environment variables to it. Routing therefore comes from variables such as `ANTHROPIC_BASE_URL` and `ANTHROPIC_AUTH_TOKEN`, either inherited from the parent process or supplied through the SDK's `env` option. In Python:

```python
options = ClaudeAgentOptions(
    env={
        "ANTHROPIC_BASE_URL": "https://llm-gateway.example.com",
        "ANTHROPIC_AUTH_TOKEN": os.environ["GATEWAY_KEY"],
    }
)
```

The two SDKs treat `env` differently. Python merges it on top of the inherited environment, while in TypeScript `options.env` replaces the environment entirely unless `process.env` is spread into it.